**The pull request template of the Claude Cookbooks repository**

The Claude Cookbooks are a collection of code and guides that help developers build with Claude, kept in the GitHub repository anthropics/claude-cookbooks. The repository's template for pull requests (PRs) is the file `.github/pull_request_template.md`. It is divided into five sections, in this order: Description, Type of Change, Cookbook Checklist (if applicable), Testing, and Additional Context.

Description comes first and calls for a clear and detailed account of the changes. When the contribution is a cookbook, the contributor is also asked to explain two things there: what the cookbook demonstrates and why it is valuable.

Type of Change follows as a list of six checkboxes. The options are not exclusive, since the contributor checks every one that applies by replacing `[ ]` with `[x]`. The six are a new cookbook, a bug fix that fixes an issue in an existing cookbook, a documentation update, a code quality improvement such as refactoring or optimization, a dependency update, and "Other", which the contributor is asked to describe.

A note closes the template with a warning: "Pull requests that do not follow these guidelines or lack sufficient detail may be closed." The stated reason is that this helps maintain high-quality, useful cookbooks for the community. The same note asks anyone who is unsure about a requirement to open an issue and discuss it before submitting a PR.